# Decision guide: which Compliance API activity shows how a Claude Design project was shared?

A Claude Design project can reach more people in four ways, and `GET /v1/compliance/activities` reports each under its own activity type. Choose the type by the question you are asking.

**Did a particular person, group, or agent receive access?** Read `design_project_member_added`. It gives the `design_project_id`, the member's `principal_id` and `principal_type`, and the granted `role`, which is "viewer", "commenter", or "editor". An access group (type "compartment") can only ever view, whatever other members may do.

**Did the project's link change?** Read `design_project_sharing_updated`. It covers link-sharing settings, meaning who the link works for and what visitors who open the project through it may do. The latter is in `new_link_permission`: "view", "comment", or "edit". Grants to individual members never appear here, because they belong to `design_project_member_added`.

**Did a template or design system become findable across the organization?** Read `design_project_published`. Publishing of this kind makes the item discoverable by everyone in its organization, and the optional `project_type` is "template" or "design_system".

**Did content leave the project as a claude.ai artifact?** Read `design_project_artifact_published` (`DesignProjectArtifactPublished`). It means a snapshot of one of the project's files became viewable outside the project's sharing settings. The activity carries `design_project_id` (for example "design_proj_01HX...") and an optional `project_type` of "project", "template", or "design_system".

Two pairs are easy to confuse. The two "published" activities differ in what they expose: one makes a template or design system discoverable in the organization, and the other produces an artifact from a file. The permission words differ as well: member roles are "viewer", "commenter", and "editor", while link permissions are "view", "comment", and "edit".